The audio-guide kiosks in a natural history museum build their HTTP requests to the Claude API by hand, with no SDK. The developer wants visitors' questions answered using a capability that is still experimental, and has been hunting for a special URL or a switch in the JSON body.

On the Claude API, a raw request opts in through a header. A beta is an experimental feature that isn't yet part of the standard API, and the request names it in `anthropic-beta`:

```http
POST /v1/messages
Authorization: Bearer YOUR_API_KEY
anthropic-version: 2026-10-21
anthropic-beta: BETA_FEATURE_NAME
content-type: application/json
```

`BETA_FEATURE_NAME` is a placeholder. The real value is stated in that feature's documentation and should be copied exactly. An invalid name, or a beta that the organization has no access to, produces a `400` error.